**Splitting markdown at its section headers**

A markdown document can be turned into chunks for Retrieval Augmented Generation (RAG) with Claude on Google Cloud's Vertex AI by cutting wherever a newline is followed by `## `, the section header marker. Python's `re.split` does this in one call with the regular expression `r'\n## '`. Documents without such headers, as plain text files or PDFs may be, give it nothing to split on. Wrapped as a function, it is `chunk_by_section`:

```python
import re

def chunk_by_section(document_text):
    pattern = r'\n## '
    return re.split(pattern, document_text)
```